Managing an email audience from Claude involves adding, importing and deleting contacts, and creating or deleting segments and tags. Eight tools in one Claude marketplace plugin are named for those jobs:

```
migma_add_contact
migma_bulk_import_contacts
migma_create_contact_import
migma_batch_delete_contacts_by_email
migma_create_segment
migma_delete_segment
migma_create_tag
migma_delete_tag
```

The shared `migma_` prefix comes from the name of the plugin that provides them, the email marketing plugin Migma.